How execution takes trust boundaries into account, how a chain is ordered by priority, and what audit mode means are three questions that a standard for intercepting agent context has to settle. In the Model Context Protocol (MCP), they are assigned to the Interceptors Working Group. Its 2026-04-21 charter names them the trust-boundary-aware execution model, priority-based chain ordering, and audit mode semantics, and lists them next to validator and mutator types and lifecycle hooks.